**Q: What problem was Cresta trying to solve when it built Conductor?**

A: Building and maintaining customer experience agents forces an organization to make key decisions about operating requirements. Three stand out: what the agent needs to know, which systems it must access, and where its behavior should be flexible or deterministic (bound by explicit business rules). Cresta wanted to make that judgment available to more teams without each one starting from scratch. Conductor, Cresta's natural language agent builder running on the Claude Agent SDK, is the result of that aim, according to Anthropic's October 2026 article on the company.